# How the Browser Automation Demo Is Built

The Browser Automation Demo, kept in the `browser-use-demo` folder of Anthropic's claude-quickstarts GitHub repository, shows how to build browser automation with Claude using Playwright. Every browser action, including navigate, click, type, scroll and form_input, is a method in `browser_use_demo/tools/browser.py`, written against Playwright's async API.

The whole demo runs inside one Docker container, arranged in five layers. At the top is a Streamlit interface, where the user interacts. Beneath it sit the Claude API and the browser tool, through which Claude controls the browser. The third layer, Playwright with Chromium, performs the browser automation. An XVFB virtual display comes fourth, and a VNC/NoVNC server at the bottom provides visual access.

Four parts of the code matter most to a reader of the project. `browser.py` is the main tool and holds all the browser actions. `loop.py` is the sampling loop that makes API calls and handles the responses. `streamlit.py` is the chat UI. The `browser_tool_utils/` folder contains JavaScript utilities for extracting the DOM (the page's element structure), finding elements and manipulating forms.

Those JavaScript utilities support one of the demo's core patterns, the element reference. They generate `ref` identifiers for elements on a page, and an action can target an element by its `ref`. This keeps targeting reliable across screen sizes and replaces brittle pixel coordinates. The README describes the demo as intended for learning and development only, and not for production use.